A deal team reading a diligence memo needs to see how much was reviewed and what is missing, not only the issues. One memo per request list category, with findings ordered by severity, shows documents reviewed (N of M), coverage (all, above a dollar threshold, or top N), counts by severity, a "Bottom line" giving the single key point, and the findings in house format. It ends with gaps in the virtual data room (VDR):

```markdown
## Gaps

- [Request list item with no responsive document]
- [Document referenced but not in VDR]
```

This layout is Step 5 of the corporate-legal plugin's `diligence-issue-extraction` skill in Anthropic's claude-for-legal repository.